# Design Note: Labeling Session Status in a Job Dashboard

Our dashboard shows jobs that run as Claude Managed Agents sessions (beta). The first draft mapped `running` to "Busy", `idle` to "Done", and `terminated` to "Succeeded". Each of those labels misleads, and the fourth status, `rescheduling`, was missing.

**`idle` becomes "Waiting for input".** A session does go `idle` when it completes its work, but the status covers more cases. The agent may be waiting for a user message or for a tool confirmation. A session created without `initial_events` starts in `idle` before any work has been sent. A workflow run may also still be open while the session is `idle`. For these reasons the dashboard must not mark a job as complete from this status alone.

**`running` becomes "In progress".** The status means that the agent is actively executing. With async tools, however, a session can remain `running` while the agent is only waiting on them. The "Edit tools" button interrupts the session before updating the agent, so it needs a warning: the interrupt ends the work being waited for.

**`rescheduling` becomes "Retrying".** A transient error has occurred and the retry is automatic. The dashboard shows the state and offers no manual retry.

**`terminated` becomes "Ended".** Two causes lead here: an unrecoverable error, or archiving of the session. Normal completion is not one of them, so the success badge is removed from this status.